The on-call engineer at a research-assistant startup gets an alert that a new file has appeared in the company's bucket under `review-cases/`. It concerns one client's use of Claude, and she needs to know how soon to act and where to answer.

The file is a Safety Case. With Enterprise Frontier Safeguards (EFS), in beta on Claude Models on Google Cloud (Google managed), one appears in `gs://YOUR_BUCKET/review-cases/` when automated review finds possible misuse. The platform has 7 calendar days to respond, or Anthropic may take action.

Responding takes two steps. First, investigate the Safety Case. Second, save a response file in the same bucket at this path:

```
gs://YOUR_BUCKET/review-responses/CASE_ID.json
```

`CASE_ID` is the Safety Case's `id` value. Because the deadline counts calendar days, a weekend uses up part of the window.